Inscribe's AI Risk Agents, tools powered by Claude that automate fraud detection, document verification, and risk analysis, produced a 70x increase in output in one client example. A representative of that client, described in Anthropic's case study as a leading fintech, said: "We've increased our loan application processing capacity by 70 times without adding headcount with Inscribe's AI Risk Agents." The figure comes from this single client.